**The Claude Sonnet 5 tokenizer**

Claude Sonnet 5 uses a new tokenizer that produces approximately 30 percent more tokens for the same text. The exact increase depends on the content and on the shape of the workload. One consequence concerns `max_tokens`, the Claude API's hard limit on total output: values tuned for Claude Sonnet 4.6 might truncate equivalent output on Claude Sonnet 5.